# Questions about a Claude Code status line that appears but looks wrong

The status line is the script-driven bar at the bottom of Claude Code. These answers cover cases where it renders but its contents are surprising.

**Why do I see `--` or empty values?**
Before the first API response completes, some fields in the JSON sent to your script may be `null`. Give them fallbacks. In jq, `// 0` substitutes zero:

```bash
input=$(cat)
used=$(echo "$input" | jq -r '.context_window.used_percentage // 0')
```

Values that remain empty after multiple messages call for a restart of Claude Code.

**Why is my context percentage lower than what `/context` reports?**
The bar uses the counts from the most recent API response. The `/context` command starts from those and adds an estimate for messages added afterward, which can make it read higher until the next response arrives. For the simplest accurate context state in a script, read `used_percentage`.

**My script prints a link. Why can't I click it?**
Links in the bar rely on OSC 8, an escape sequence for terminal hyperlinks, and the terminal has to support it. iTerm2, Kitty and WezTerm do. Terminal.app has no support for clickable links. Sessions running over SSH or inside tmux may have OSC sequences stripped, depending on how they are configured.

**My terminal supports OSC 8 and the link text shows. What else could it be?**
Claude Code may not have detected the support. The `FORCE_HYPERLINK` environment variable overrides detection when it is set before launch. Use `FORCE_HYPERLINK=1 claude`, or in PowerShell `$env:FORCE_HYPERLINK = "1"; claude`.